A lawyer juggling AI reviews for several separate matters wants each one's files kept apart.

The `aia-generation` skill, in the ai-governance-legal plugin of Anthropic's anthropics/claude-for-legal repository, checks `## Matter workspaces` in the practice-level CLAUDE.md. When `Enabled` is `✗`, the default for in-house users, skills use practice-level context and the matter machinery is invisible. When workspaces are enabled and no matter is active, Claude asks which matter the AI impact assessment is for, and the user runs this command or says `practice-level`:

```
/ai-governance-legal:matter-workspace switch <slug>
```

The skill then loads the active matter's `matter.md` for matter-specific context and overrides, and writes outputs to:

```
~/.claude/plugins/config/claude-for-legal/ai-governance-legal/matters/<matter-slug>/
```

It tells Claude never to read another matter's files unless `Cross-matter context` is `on`.